**What a channel server receives for an approval prompt**

To show a tool approval prompt on a remote device, a Claude Code channel server (an MCP server, in research preview) needs an identifier for the request, the name of the tool, a summary of the call, and the arguments. Claude Code supplies these as four strings in `params`, named `request_id`, `tool_name`, `description`, and `input_preview`, with `tool_name` holding values like `Write` or `Bash`. They travel over ordinary MCP transport, but the method and its schema are extensions specific to Claude Code. The method is `notifications/claude/channel/permission_request`.